**Q: Before our team drops the API key and switches Claude Code Action to federated auth, is there any feature that behaves differently afterwards?**

Inline comment classification does. In Claude Code Action, that feature (`classify_inline_comments`) currently requires `anthropic_api_key`. When the action authenticates through Workload Identity Federation, which swaps the workflow's GitHub OIDC token for a short-lived Anthropic access token, classification is skipped and unconfirmed inline comments are posted directly.

Adding the key back next to the federation inputs does not give you both. A static credential such as `anthropic_api_key` takes precedence over the federation inputs, and federation will then not be used.